The phrase "returned as a JSON object" once described `structuredContent`, the structured output of a tool result, in the Model Context Protocol (MCP) tools specification. That wording did not fit a field able to carry arrays and primitives. Its removal was requested by SEP-2106 (created 2026-01-06, Final), which also asked for new examples showing array responses and for a clarification that any JSON value is acceptable when it conforms to `outputSchema`, the tool's declared output schema.